Because the plan makes no claim about durations, the code-modernization plugin rules out the Mermaid `gantt` chart and shows only sequence and dependencies, in a `flowchart LR`. The order on that chart depends on the kind of move. Moving to a newer version of the same stack goes build-graph leaf-first, so libraries precede the apps using them. Rewriting across stacks follows the strangler fig, beginning where risk and dependencies are lowest. Between 3 and 6 phases result, and the `modernize-brief` command records them under Phased Sequence in the Modernization Brief.